Return values for tool runner tools come in two forms: a string or content blocks. Which form a tool uses depends on the tool signature of the particular Anthropic SDK. The tool runner is the beta helper that executes tools when Claude calls them. A string result is turned into one text content block. Content blocks may be text, image, or document blocks, and they make multimodal results possible.